A student building a plugin for a course project has labelled the two situations in her Claude Code agent "Normal usage" and "User needs help". Her mentor says the labels tell a reader nothing, and she asks what better ones look like.

Both labels appear as bad examples in "Agent Triggering: Best Practices", a reference in the agent-development skill of Anthropic's plugin-dev plugin. The guide rejects "Normal usage" as not specific and "User needs help" as vague. In an agent's "When to invoke" section, each scenario bullet starts with a bold lead, and the guide says its purpose is to be a short noun phrase identifying the situation type. Its good examples are "User-requested review after a feature lands", "Proactive review of newly-written code", "Pre-PR sanity check" and "PR updated with new logic". She can rename her scenarios in the same style.